The hosted Claude Code offering runs sessions on Anthropic's infrastructure, and Anthropic still recommends it for most enterprises. Anthropic stated this on Aug 6, 2026, when it announced self-hosted environments, the public beta alternative that runs sessions on compute the organization owns. Its stated reason is that the hosted offering leaves the organization nothing to run or maintain.